`client.beta.vaults.credentials.update` is the Python SDK method for rotating a credential stored in a Claude Managed Agents vault (beta), a per-user collection of credentials. It takes the credential ID as the first argument, plus `vault_id` and an `auth` object. For an `mcp_oauth` credential, which holds OAuth tokens for an MCP server, `auth` carries the new access token, its expiry and the new refresh token. Here `credential` and `vault` are existing records:

```python
client.beta.vaults.credentials.update(
    credential.id,
    vault_id=vault.id,
    auth={
        "type": "mcp_oauth",
        "access_token": "xoxp-new-...",
        "expires_at": "2099-12-31T23:59:59Z",
        "refresh": {"refresh_token": "xoxe-1-new-..."},
    },
)
```